**When is Kubernetes worth it for a Claude Agent SDK agent, and is it a rewrite?**

We have the agent working on Modal. Our next step is serving several tenants, and a colleague says moving to a cluster means rebuilding the agent and changing how clients call it.

**Answer:** Your colleague is mistaken if you follow the Claude Cookbook recipe "Hosting your agent". Its tier 3, Kubernetes, keeps the agent image and the HTTP interface identical to those in the Docker and Modal tiers. What gets added is the machinery around the container: an authenticating gateway, pod-per-session routing, a standby pool of pre-warmed pods and egress lockdown.

The tier is intended for multi-tenant production, regulated environments, and any situation where you need full control over networking, isolation and cost. Serving several tenants in production is one of the cases it was designed for.